**Q: I've just inherited our Claude Desktop rollout, which is a third-party (3P) deployment. What choices do I have for handling updates, and which should I pick?**

A 3P deployment of Claude Desktop gives you three options:

1. **Leave auto-update enabled.** This is the recommended choice, because fixes reach users without IT intervention.
2. **Switch to a slower release channel.** Devices get releases later. You do this by setting `releaseChannel` to `staggered`, which has no effect on Linux or on Microsoft Store installs.
3. **Disable auto-update.** You then distribute new versions through your MDM (mobile device management) system on your own schedule. The key is `disableAutoUpdates`, and on Linux it doesn't stop apt updates of the standard package.

Unless you need releases delayed or fully under your control, keep auto-update on.